An agent that calls nothing but MCP tools can go many replies without an answer from a client or from a worker, the process that runs tools like `bash`. Self-hosted Claude Managed Agents caps such a streak at 500 tool-calling replies in a row on the primary thread, and you can't change that number. Reaching the cap ends the turn with `tool_use_limit_reached_error`.